Mods are a kind of Claude Code plugin. What defines them is that they run JavaScript inside Claude Code. An organization that manages Claude Code for its members has two options for controlling mods: it can turn them off, or it can limit them. Administrators setting plugin policy for their machines can treat mods as a category of plugin with its own management choices.